**`resolveSettings()` return value in the TypeScript Agent SDK**

`resolveSettings()` is an alpha function in the Claude Agent SDK for TypeScript (`@anthropic-ai/claude-agent-sdk`), and its API may change before stabilization. It resolves to a `ResolvedSettings` object with three properties. `effective` is the merged `Settings` after all enabled sources are applied in precedence order. `provenance` records, for each top-level key in `effective`, which source supplied the value. `sources` is an array of each source's raw settings, ordered from lowest to highest precedence.

```typescript
// ResolvedSettings properties
effective: Settings
provenance: Partial<Record<keyof Settings, ProvenanceEntry>>
sources: Array<{ source, settings, path?, policyOrigin? }>
```